The service principal named in the AWS KMS key policy for customer-managed encryption keys (CMEK) on Claude Platform on AWS is `aws-external-anthropic.amazonaws.com`, and the policy gives it access to your key. In a policy statement it appears like this:

```json
"Principal": {
  "Service": "aws-external-anthropic.amazonaws.com"
}
```

Use only the name that Anthropic publishes in its documentation. A principal name that arrives by email or chat should never be used.